The prorated credit on a Claude Team plan is issued when a member is removed, on one condition: that member must have occupied an additional seat beyond the five members the plan includes by default. The credit applies to the current billing cycle. The removed person's access to Claude ends immediately upon removal.